Session creation, and not only workflow runs, is at stake when dynamic workflows are switched off on a self-hosted Claude Managed Agents server. Once they're off, any agent that has workflows can't start a session. Dynamic workflows are on by default, so this situation comes from a configuration change. The responsible setting is `workflows.enabled`, whose environment variable is `CMA_WORKFLOWS__ENABLED`: `true` lets agents start workflow runs, and `false` stops them.